**`athlete_name_dicts`: parsing repeated tags in a Claude reply**

`athlete_name_dicts` is the list of dictionaries that the Claude Cookbook recipe "Prompting Claude for JSON mode" (March 3, 2024) builds from several JSON objects, each of which Claude placed in its own `<athlete_name>` tag. A Python list comprehension runs `json.loads` on every match that `extract_between_tags` finds in `message`, the reply text.

```python
import json
import re

def extract_between_tags(tag: str, string: str, strip: bool = False) -> list[str]:
    ext_list = re.findall(f"<{tag}>(.+?)</{tag}>", string, re.DOTALL)
    if strip:
        ext_list = [e.strip() for e in ext_list]
    return ext_list

athlete_name_dicts = [json.loads(d) for d in extract_between_tags("athlete_name", message)]
```